**What's new in the PopHIVE plugin version shown in the Claude marketplace?**

The version of the PopHIVE Public Health Data plugin described in its Claude marketplace listing added three new datasets. The first covers hospital capacity, the second covers injury and overdose deaths, and the third covers youth mental health emergency department visits. These joined the other data that the listing describes: childhood immunization data, respiratory disease surveillance, wastewater monitoring, Google Health Trends and chronic disease prevalence data. The youth mental health addition is specifically a dataset of emergency department visits, and the injury and overdose addition is specifically a dataset of deaths.